Finding the bad entry in an array filter takes no guesswork on the Claude Platform Compliance API. The 400 `invalid_request_error` for a failed value places the element's position directly after the parameter name, so the client knows which item to correct before resending. An unsupported activity type at position 0 of the `activity_types[]` filter, for example, is reported as `activity_types[].0: Input is not one of the permitted values.`